**Working out what access to request before calling Claude with `AnthropicGoogleCloud`**

Before asking a project owner for access, a developer needs to know which permissions and roles exist. If the code uses an Anthropic SDK client whose name contains `GoogleCloud`, such as `AnthropicGoogleCloud` or the C# `AnthropicGoogleCloudClient`, the offering in use is Claude Models on Google Cloud (Anthropic managed). Each of the two Google Cloud offerings of Claude has its own IAM roles, so access to one is granted apart from access to the other. For the Anthropic managed offering, the lookup happens at https://platform.claude.com/docs/en/api/claude-models-on-google-cloud-anthropic-managed-iam-permissions.